**`return next(e)` in a Claude Code `ui.render` hook**

`return next(e)` passes the event on unchanged, which leaves a render site as Claude Code draws it. Mod hooks often do this for some events and not others. The JavaScript hook below reads `calls`, a tool-call counter kept by another hook, and leaves the spinner alone until there is a call to count. Before the first tool call, the spinner reads `Thinking…`, as it does without the mod.

```javascript
on('ui.render', { component: 'Spinner' }, async ($, e, next) => {
  if (calls === 0) return next(e)
  return next({ ...e, props: { ...e.props, suffix: ' · tool calls: ' + calls + '…' } })
})
```